A treasury analyst at a gaming studio keeps dozens of wallet addresses and a few exchange accounts in a spreadsheet, and he needs them all in TRES Finance. An older document he found mentions `wallets-upload-v3`. That name is a legacy alias; in the TRES Finance plugin for Claude Code the current skill ID is `tres-wallets-upload`.

The skill uploads and onboards multiple on-chain wallets or exchange accounts, taking them from a CSV/Excel file or typed in manually. It guides the analyst through wallet type selection, input collection and validation, then shows an editable HTML preview where he can adjust entries. Exchange credential collection follows, and the last step is batched creation via the TRES MCP API.